Rotating the sandbox account's password in Anthropic Sandbox Runtime (srt) on Windows takes no separate tool, and neither does reconciling the Windows Filtering Platform (WFP) filter set. Both happen when the original setup step is repeated, because that step is idempotent. It is otherwise needed once per machine, and it elevates itself with a single UAC prompt. Windows support is alpha. The step is invoked through npx as follows:

```powershell
npx @anthropic-ai/sandbox-runtime windows-install
```